A request can get a refusal from its first Claude model and then a 400 error from the next one, without the developer having changed anything in between. The unchanged settings are the explanation: they were forwarded as written to a model that might not take them. `speed: "fast"`, the fast mode setting, is commonly responsible. This forwarding is how a retry works in client-side fallback, the beta SDK middleware that tries a developer's listed models after a refusal.